A retired chef who enjoys technology podcasts keeps hearing that machines will soon cook entire meals at home. He doubts most people want that, and he wonders what the people building kitchen AI think.

The co-founders of Gambit Robotics, Nicole Maffeo and Eliot Horowitz, hold a two-part view, described in Anthropic's case study on their company. In the long term, they believe the future of the home is specialized, distributed robotics, including robotic arms capable of end-to-end cooking. In the near term, they see a massive opportunity in augmentation and assistance. Maffeo said: "People primarily want assistance to make cooking easier, quicker, and to get better results, not end-to-end automation." Gambit's Claude-powered device takes the assistance route, guiding a person who does the cooking. For Gambit, success means better food in less time.